Go habit made the developer of an animal shelter's pet-bio writer type `stream, err :=` when starting Claude's incremental reply. The compiler complains about the number of values, and the developer wonders where failures get reported instead.

`client.Messages.NewStreaming` in the Claude API Go SDK returns one value only, the stream. It takes two arguments: a context, for which `context.Background()` works, and an `anthropic.MessageNewParams` describing the request. Errors are read later, from `stream.Err()`, once iteration has ended.

```go
stream := client.Messages.NewStreaming(context.Background(), anthropic.MessageNewParams{
    Model:     "claude-opus-5-6",
    MaxTokens: 64000,
    Messages: []anthropic.MessageParam{
        anthropic.NewUserMessage(anthropic.NewTextBlock("Write an adoption bio for a shy beagle")),
    },
})
defer stream.Close()

for stream.Next() {
    _ = stream.Current() // handle the event here
}
if err := stream.Err(); err != nil {
    log.Fatal(err)
}
```

The `err` variable moves from the first line to the `if` statement below the loop.